**Do I have to schedule a code execution tool upgrade before adopting Agent Skills? Our wrapper library hardcodes the August-dated version.**

No upgrade is needed for Skills if that version is `code_execution_20250825`. Agent Skills on the Claude Messages API require code execution, and any current version of the code execution tool meets the requirement. That covers `code_execution_20250825` as well as `code_execution_20260521`, the version in Anthropic's Skills examples. In Python, either of these works alongside `container.skills`:

```python
tools=[{"type": "code_execution_20250825", "name": "code_execution"}]
```

```python
tools=[{"type": "code_execution_20260521", "name": "code_execution"}]
```

Should you move to another version later, copy the exact tool `type` listed on the code execution tool's documentation page.